**`client = anthropic.Anthropic()` with empty parentheses under Kubernetes WIF**

This line of the Anthropic Python SDK is all the client setup needed in a Kubernetes pod configured for Workload Identity Federation (WIF). The constructor takes no credentials. It reads `ANTHROPIC_IDENTITY_TOKEN_FILE`, `ANTHROPIC_FEDERATION_RULE_ID`, `ANTHROPIC_ORGANIZATION_ID`, `ANTHROPIC_SERVICE_ACCOUNT_ID` and `ANTHROPIC_WORKSPACE_ID` from the pod's environment.

```python
import anthropic

client = anthropic.Anthropic()

message = client.messages.create(
    model="claude-opus-5-6",
    max_tokens=1024,
    messages=[{"role": "user", "content": "Hello, Claude"}],
)
print(next(block.text for block in message.content if block.type == "text"))
```

The request goes to `claude-opus-5-6`, and the last line prints the first text block of the reply.